**I manage patent and trademark portfolios. What integrations is Claude for Legal still looking for on the IP side?**

The wanted list in CONNECTORS.md of Anthropic's anthropics/claude-for-legal repository names connectors that would make specific plugins significantly more useful. For the `ip-legal` plugin, it asks for IP management systems (Anaqua, Clarivate IPfolio, AppColl, Patrix, Alt Legal, FoundationIP) to give full docket sync for portfolio tracking. It wants USPTO TSDR / Trademark Status for trademark status and deadlines in brand management, and Jira / Linear / Asana so that OSS (open-source software) clearance can monitor and respond to incoming tickets. Also requested is USPTO access by customer number, providing full portfolio status and deadlines rather than just per-application lookup.